A charge can appear for a Claude API request whose response failed to match the JSON schema that the developer supplied. Mismatches of this kind are rare, but a cost estimate should not treat them as automatically unbilled. This is a billing consideration of structured outputs, the feature for getting schema-shaped JSON from Claude through `output_config.format`: the request might be billed when Claude can't match the schema.